**When a Zoom Video SDK peer starts video, `attachVideo()` puts it on the page by itself, doesn't it?**

Not in the pattern from the framework-integrations guide in the partner-built Zoom plugin, in Anthropic's knowledge-work-plugins repository. There, `stream.attachVideo()` returns an element, and your code adds it to the page with `container.appendChild(el)`. This happens in the `peer-video-state-change` handler when `action === 'Start'`. Any other action leads to `stream.detachVideo(userId)`.

```typescript
client.on('peer-video-state-change', async ({ action, userId }) => {
  if (action === 'Start') {
    const el = await stream.attachVideo(userId, VideoQuality.Video_360P);
    container.appendChild(el);
  } else {
    await stream.detachVideo(userId);
  }
});
```

In this code, `stream` comes from `client.getMediaStream()` after joining, `container` is the element that holds the videos, and `VideoQuality` is imported from `@zoom/videosdk`.